The shape of the `input` that a tool accepts, which is also the shape the model will produce, is described by a JSON schema in the Claude API's beta Messages API. That schema follows draft 2020-12 and has three listed fields: `type: "object"`, an optional map called `properties`, and an optional array of strings called `required`. The beta reference names this object `BetaResponseToolInputSchema`.